Which identifier does a Claude Enterprise project tag request (beta) need? That depends on the task. Putting `CC-4410` on a tag key's list of values requires the tag key's ID, such as `tkey_011CApj74oBi3YEPAowfXi4W`, found in the `id` field of the tag key object. Applying a tag to a claude.ai project, or taking one off, requires the tag key's name, such as `cost_code`, found in the `key` field.